**If Claude calls my tool from inside its own code, do I even see that call?**

*I assumed that once Claude writes a script to call tools, those calls vanish into the sandbox and never show up in the API response. Is that right?*

No, they stay visible. Programmatic Tool Calling (PTC) lets Claude write code that calls your tools from the code execution environment. In the Claude Cookbook's Python PTC example (published November 24, 2025, using claude-sonnet-4-6), every call made by the script appeared in the Claude API response as its own Tool Use block. Each block carried a `toolu_` ID, the tool name and the JSON input. The cookbook's visualizer showed one like this:

```
Tool Use: get_custom_budget
ID: toolu_01EaaJ3SikeniibPsEdAqXo8
Caller: code execution environment
Input: {"user_id": "ENG003"}
```

The caller label marks it as coming from Claude's code.